**Contents of the AppFollow AI Toolkit plugin for Claude?**

The AppFollow AI Toolkit plugin bundles one connection and six skills. The connection is named Appfollow and connects to mcp.appfollow.io. The skills are:

- aso-audit, a read-only audit of one app's store listing
- competitors, which finds rivals and builds a competitive audit
- feedback-analysis, which reports on user feedback over a time window
- keyword-tracking, which follows keyword ranks over time
- search, which finds an app on the App Store or Google Play and starts tracking it
- using-appfollow, the always-loaded discipline for every skill in the toolkit